Page size in a FHIR search is left to the server when the client does not state one, and that server-defined default is often 10-100 results. A client that wants a particular number of results per page sets it with the `_count` parameter. This description comes from the pagination reference that Anthropic includes with the `fhir-developer` skill in the Claude for Healthcare plugin. Adding the following to a search URL asks for pages of ten results:

```
_count=10
```